`claude_project_file_deletion_failed` is an activity type in the Claude Compliance API feed, which is listed with `GET /v1/compliance/activities`. It records that a request to delete a file from a Claude project failed. The response object is named `ClaudeProjectFileDeletionFailed`. Its `claude_project_id` field is a string, while `claude_file_id` is optional and can be null. When `claude_file_id` has a value, it holds the tagged ID of the file that was not deleted, in the form "claude_file_01HX...".